**We baked our private CA into the proxy's container image. Do I still have to mount a CA bundle for an `https://` route?**

No. On a Claude Enterprise MCP tunnel, a CA that you added to the proxy's image is handled like a public certificate authority. Enable this in the proxy settings:

```yaml
upstream:
  tls:
    include_system_cas: true
```

The mounted bundle is for any other private CA: set `upstream.tls.ca_file` to a bundle that holds the CA and is mounted in the proxy's container, and keep whichever CAs the bundle already has. Any route whose internal URL starts with `https://` needs one of the two settings. They go under `gateway.config` in chart values, or in `config/mcp-proxy.yaml` on Docker Compose.